**Handing a CSV to an agent and getting its report back**

*We run Claude Managed Agents on our own server. I have a CSV that the agent should analyze, and I want the report it writes. I assumed I'd need to paste everything into messages. Is there a proper route for files?*

There are two. On a self-hosted Claude Managed Agents server, data reaches a session and leaves it through the sandbox's working directory or through the Files API. Both routes cover both directions, so either one can carry your CSV to the agent and bring the report back out. Your client code reaches the self-hosted server the usual way: `ANTHROPIC_BASE_URL` holds the server's address, and `ANTHROPIC_API_KEY` holds the server API key rather than a Claude API key.